An engineer whose stack sits on AWS, or on Azure-hosted Microsoft Foundry, will find no Mythos model listed for keeping thinking valid across an API-written summary. That gap covers Amazon Bedrock, Claude Platform on AWS and Microsoft Foundry (hosted on Azure) alike. To run the compaction and preserved thinking beta with Claude Mythos 5.1 or Claude Mythos 5.2, the engineer sends Messages API requests through Microsoft Foundry (hosted on Anthropic), Claude Models on Google Cloud (Google managed) or the Claude API instead.